**I set `CLAUDE_CODE_ENABLE_TELEMETRY=1` and metrics reach my collector fine, but I get no traces from Claude Code. Isn't that flag enough?**

It isn't. Span tracing in Claude Code is a beta feature with its own required switch. Keep `CLAUDE_CODE_ENABLE_TELEMETRY=1`, add `CLAUDE_CODE_ENHANCED_TELEMETRY_BETA=1`, and then pick a destination with `OTEL_TRACES_EXPORTER`:

```bash
export CLAUDE_CODE_ENABLE_TELEMETRY=1
export CLAUDE_CODE_ENHANCED_TELEMETRY_BETA=1
export OTEL_TRACES_EXPORTER=otlp
claude
```

Claude Code also accepts `ENABLE_ENHANCED_TELEMETRY_BETA` as the name of the beta switch. `OTEL_TRACES_EXPORTER` takes a comma-separated list of exporter types, such as `console` and `otlp`, and `none` disables trace export. The `otlp` exporter uses your common OTLP settings for endpoint, protocol and headers.